An IT support technician, Mei-Ling, prepares laptops for a team of data analysts. Her Claude Code setup notes have grown into a checklist of workarounds: some machines have a Node version that is too old, and on others the npm install stops with EACCES (permission denied). She wants a single command that gets around both problems.

The Claude Code native installer does that:

```bash
curl -fsSL https://claude.ai/install.sh | bash
```

Claude Code requires Node 18 or later, and an older version leads to "Node version not supported" or a silent crash on launch. The native installer bundles its own runtime, so it avoids that problem entirely. It also serves as the alternative to npm when an npm install fails with EACCES, an error that usually comes from running the install with sudo or from a root-owned global npm directory. Mei-Ling should not retry npm with sudo.